**When Claude drafts a Zoom integration plan with plan-zoom-integration, I assume it wraps up with a full launch checklist. Is that how it ends?**

No, the ending the skill asks for is smaller than that. In the partner-built Zoom plugin from Anthropic's knowledge-work-plugins repository, the plan-zoom-integration skill gives this as its sixth and final workflow step: "End with the smallest deliverable that proves the architecture." Launch does appear in the plan, as the last of four implementation phases after prototype, core integration, and reliability. The close of the plan, however, identifies the minimal piece of work that would show the chosen Zoom architecture holds up.